To learn when a Claude Managed Agents (beta) webhook event occurred, use the `created_at` field of the payload, spelled `createdAt` in the Java and PHP SDKs and `CreatedAt` in C# and Go. A second clock belongs to the delivery attempt: it is stamped at signing and regenerated for each retry, so retried deliveries still pass the SDK's freshness check on stale payloads. That per-attempt value is the `webhook-timestamp` header.